Missing spans for Claude API calls in a PHP service point to a first thing to check: whether the application has registered a tracer provider. A span is the trace record of a single operation, and the Anthropic PHP SDK produces one for every request it sends when that registration has happened. The feature is the SDK's OpenTelemetry tracing, and the provider must be an OpenTelemetry tracer provider.